**How to clear a DCF workbook for delivery under the dcf-model skill**

These steps come from the dcf-model skill in Anthropic's anthropics/financial-services repository, which directs Claude in building discounted cash flow (DCF) models. They apply to a standalone .xlsx file; inside a live Excel session with Office JS, Excel calculates natively and no separate recalculation step is needed.

1. **Check the fonts.** Inputs are blue, formulas are black, and links between sheets are green.

2. **Recalculate.** Run `python recalc.py model.xlsx 30` and read `status`. On `"errors_found"`, look at `error_summary`, consult TROUBLESHOOTING.md for debugging guidance, make the fixes and run it again. Repeat until the result is `"success"`, meaning no formula errors remain.

3. **Spot-check three things.** Pick one free cash flow (FCF) formula and confirm it references the correct assumption rows. Change the case selector, the cell holding 1, 2 or 3 for Bear, Base or Bull, and confirm that the consolidation column updates. That column pulls the selected scenario's values into one place. Finally, confirm that revenue formulas reference the consolidation column instead of nested IF formulas.

4. **Validate the numbers.** Operating expenses (OpEx) must be based on revenue, not gross profit. Terminal value, the value assigned to cash flows beyond the projection period, should be 50-70% of enterprise value. Terminal growth must be below the weighted average cost of capital (WACC), and the tax rate should fall in 21-28%.

5. **Check the name.** The file follows the pattern `[Ticker]_DCF_Model_[Date].xlsx`.